For an internal talk on protocol history, a developer advocate needs to credit the people who proposed dropping connection state from the Model Context Protocol (MCP), and he wants to point the audience to the original pull request.

The proposal he is looking for is SEP-2575, "Make MCP Stateless", created on 2025-06-18. Five people wrote it: Jonathan Hefner (@jonathanhefner), Mark Roth (@markdroth), Shaun Smith (@evalstate), Harvey Tuch (@htuch) and Kurtis Van Gent (@kurtisvg). Kurtis Van Gent was also its sponsor. The matching pull request is #2575 in the modelcontextprotocol/modelcontextprotocol repository on GitHub, at https://github.com/modelcontextprotocol/modelcontextprotocol/pull/2575. Because the SEP is Final and kept as a historical record, his slides should send listeners to the current MCP specification for today's rules.